**Knowing the project is different from choosing the platform**

Two separate questions arise when the `ant` CLI (1.43.0 or later) runs: should it use Claude Models on Google Cloud (Anthropic managed), and which project ID applies? The first is answered yes when a platform-specific variable or flag sets the project, workspace ID or location. The second is answered by `ANTHROPIC_GOOGLE_CLOUD_PROJECT`, with a fallback read after it. That fallback can fill in the project, yet on its own it never switches the CLI to this platform. Its name is `GOOGLE_CLOUD_PROJECT`.